**Q: I set Publishing to "Open" for our Claude organization. I assume submissions still land in my queue so I can look at them before staff get them?**

They don't. With the **Publishing** setting on "Open," anything a user publishes goes straight to the organization library without review, and it's available to everyone in your Claude Team or Enterprise organization. If you want an owner to check each skill and plugin first, change Publishing to "Requires review." Submissions for review appear on the "Requests" tab in Organization settings > Plugins & skills, where a reviewer can click "Approve" or "Request changes."